`dv360-campaign-planning` is a planning skill in Display & Video 360 Skills - Automations.app, a Claude marketplace plugin for Google Display & Video 360 (DV360). According to the plugin's listing, it plans DV360 campaigns, insertion orders and line items. The skill plans them by four factors: objective, inventory, audience and conversion measurement.